During a review of a new integration, a platform engineer named Ravi asks a pointed question: once the Salesforce app's credential is entered, where does it get attached to Claude's calls? He had assumed he would need to place it inside the sandbox himself.

For the Claude Tag Salesforce connector, that job belongs to the Agent Proxy. It injects the Salesforce credential at the network boundary, which is outside the sandbox. The setup work for Ravi is the connect form under **Organization settings > Claude Tag > Claude's connectors**, where he enters the app's Consumer Key as the Client ID, its Consumer Secret as the Client secret, the Token URL, and the org's host in **Allowed websites**. The credential is Claude's own rather than a person's, and the connector uses the OAuth 2.0 client credentials flow.